Halfway through a release, a deployment agent on Claude Opus 5.5 asks to run the test suite. While the tests run, a background timer in the Python harness fires and summarizes the conversation, discarding the turn that requested them.

That is the wrong moment. A tool round lasts from the assistant's `tool_use` block until its `tool_result` comes back, and a conversation should never be compacted inside one. On Opus 5.5, which has preserved thinking on the Claude API, an assistant turn still waiting on its result goes back with its `thinking` intact.

A guard lets the timer hold off while the call is unanswered:

```python
def waiting_on_tool(messages):
    last = messages[-1]
    return last["role"] == "assistant" and any(
        block["type"] == "tool_use" for block in last["content"]
    )
```

Compaction waits until the round has finished.